**Watching session spend and time in Claude Code**

To see roughly how much a Claude Code session has cost and how long it has lasted, configure a status line, the bar at the bottom of Claude Code that runs your script and shows its output. Claude Code feeds the script JSON session data through stdin. Inside that JSON, the estimated cost sits at `cost.total_cost_usd` and the elapsed time at `cost.total_duration_ms`. A Python script reads the pair like this:

```python
import json, sys

data = json.load(sys.stdin)
cost = data.get('cost', {}).get('total_cost_usd', 0) or 0
duration_ms = data.get('cost', {}).get('total_duration_ms', 0) or 0
```